In Claude Managed Agents, `async_tools` is a per-session switch. Give it the value `{"type": "enabled"}` while creating a session, and the agent in that session can work and reply to messages while its tool calls are in progress:

```json
{"async_tools": {"type": "enabled"}}
```

The setting covers only the session being created. Async tools are in beta on select models, so the beta header `managed-agents-2026-04-01` is required.